Some Claude models in Microsoft Foundry have no Azure hosting, and some features exist only when the model runs on Anthropic infrastructure. A workload that needs either one should use the hosting option named "Hosted on Anthropic", which covers all the Claude models that Foundry makes available. The trade-off lies in deployment types: this option allows Global Standard alone, whereas the other option, "Hosted on Azure", also allows US Data Zone Standard.